**Planning for the gap in sandbox availability during recovery**

Expect a window in which no session receives a sandbox, and expect to lose Helm's history, when you recover a self-hosted Claude Managed Agents environment that GKE stripped of the Agent Sandbox `v1alpha1` API before you switched it. Existing sandboxes, their volumes, and network policies come through intact. Begin only once the cluster no longer lists `v1alpha1` and you meet the prerequisites of the move to `v1beta1`, and rehearse on staging if you can. This recovery is the sandbox chart reinstall, the answer to a `helm upgrade` that ends in `no matches for kind "SandboxTemplate"`.